**I just inherited a Claude Managed Agents project from a colleague who left, and I don't have any skill IDs written down. Where do I start looking?**

Start with the List Skills operation of the Claude Platform Skills API, which needs no skill ID in its path:

```
GET /v1/skills
```

It is a `GET` on the API's base path. Two neighbouring routes are easy to mix up with it. `GET /v1/skills/{id}` is Get Skill and retrieves a single skill, while `GET /v1/skills/{id}/versions` is List Versions and covers the versions of one skill. Both of those require an ID that you already know, so List Skills is the natural first call in your situation. Sending `POST` to `/v1/skills` would be Create Skill instead.